# Questions and answers about GitHub repositories in Claude projects

**Do I need a paid plan to use Claude's GitHub integration?**
No. It is offered on every plan, including Free. On Team and Enterprise plans, GitHub has to be turned on for the organization before you can connect your account.

**Does it work only with public repositories?**
It handles public repositories and any private ones you grant access to.

**Must I give Claude access to all of my repositories?**
No. The Claude GitHub App installation page on GitHub lets you allow all of your repositories or only specific ones.

**What if the repository belongs to a GitHub organization I don't administer?**
Request access from that same installation page. The organization's administrators then get an email notification from GitHub.

**How does code get into a project?**
A project is a Claude workspace where chats share background documents, and it must be private (unshared) to accept GitHub content. In its project knowledge section, select **+** and then **GitHub**, which sends you to GitHub to sign in if your account isn't connected. Search for the repository or paste its URL, choose files and folders in the file browser, and select **Add files**.

**How do I bring in recent changes?**
Select **Sync now** on the repository in project knowledge, particularly after major repository changes or ahead of a new analysis.

**Will Claude then know about recent commits and open issues?**
No. Claude reads file names and contents only. Commit history, pull requests, issues, and repository metadata aren't visible to it.